Settings for installing Claude artifacts as apps (beta) affect running apps when a Team or Enterprise admin turns one off. Apps that are open close, and the programs they started stop, apart from some exception cases. Nothing is uninstalled: the installed apps and the permissions people gave them stay in place, and they work again if the setting is turned back on.